**Q: I'm submitting a batch of plugins to Anthropic's directory, and the portal suddenly says "Daily submission limit reached." I only sent six for review today. What's going on?**

The developer portal at claude.ai/directory/manage lets an organization create up to 10 submissions in any 24-hour period, and the count includes more than the plugins you sent for review. Saved drafts count toward the 10, and so do submissions that were withdrawn. The limit also belongs to the whole organization rather than to you personally. Six plugins sent for review plus four drafts or withdrawn submissions created in the same 24 hours would reach it, and that is when the portal shows **Daily submission limit reached**. Each plugin folder is its own submission, so a repository holding many plugins uses one per plugin.